An organization that has not been verified through one of Anthropic's verification programs (the Cyber Verification Program is one example) cannot use Claude Mythos 5.2. The model released alongside it, Claude Fable 5.2, can be reached in six places. On AWS these are Amazon Bedrock (`bedrock-runtime`) and Claude Platform on AWS. Claude Models on Google Cloud offers Claude Fable 5.2 in both its Anthropic managed and Google managed forms. The remaining two are Claude in Microsoft Foundry and the Claude API.